**So I work on an organism that isn't human, mouse, yeast or one of the usual suspects, and the bio-research plugin's Nextflow skill doesn't recognize it. How do I tell it which genome to use?**

The nextflow-development skill suggests genomes automatically for organisms in its genome mapping, such as GRCh38 for human. When an organism is missing from that mapping, its GEO/SRA data acquisition reference says to specify the genome manually, and it offers two routes. You can list the available iGenomes references to see whether one fits:

```bash
python scripts/manage_genomes.py list
```

Alternatively, you can pass your own reference files to the nf-core pipeline. For nf-core/rnaseq, that means a genome FASTA file through `--fasta` and a GTF gene file through `--gtf`:

```bash
nextflow run nf-core/rnaseq --fasta /path/to/genome.fa --gtf /path/to/genes.gtf
```